**Doesn't the agent just pull the relevant paragraphs out of my skill? I assumed length was free.**

Length has a cost. Once an Agent Skill activates, the entire body of its `SKILL.md` file loads into the agent's context window, not a selection of paragraphs. It shares that window with the conversation history, the system context and any other skills that are active at the same moment. Each token you write therefore competes for the agent's attention with everything else in there. A paragraph of background the agent didn't need still takes up room next to the instructions that matter, so it is worth trimming content the agent can do without.